A vice president of engineering has room for one number on a board slide and wants the one that best shows work getting finished with AI help. Among the three core productivity metrics in the Claude Code ROI guide (in the `anthropics/claude-code-monitoring-guide` repository), the one rated highest is `claude_code.pull_request.count`.

This Claude Code telemetry metric measures pull requests (PRs) created during Claude sessions. The guide rates it high reliability, calling it a "strong indicator of feature completion and development velocity." By comparison, it rates commit counts medium and lines of code low.

For a per-developer view, the guide's sample calculation groups the metric by account:

```
developerId = user.account_uuid
prCount = sum(claude_code.pull_request.count) by (developerId)
```